`CLAUDE_AX_PREPARK_MS` is a Claude Code environment variable for screen reader mode, in which the terminal shows plain linear text. When it is set, its value is the number of milliseconds Claude Code holds the terminal cursor at the start of the current line before writing a new or changed line. It requires Claude Code v2.1.233 or later.